**What was shipped, where, and how to present it**

Files and lines touched, commits carrying that work and PRs opened show what a Claude Code user delivered; they appear under the heading "What you shipped". Sessions, active days and the share of usage for each project show where the work went, under "By project". Guidance on presenting all of this without overclaiming comes under "Framing for a manager". Together, these three parts make up the report generated by the Receipts plugin for Claude Code.